Swapping out the identifying content of a production request, while leaving it structured the same way and just as hard, produces a test case that still challenges a Claude application as the original did. The owner of the app should look over every such version before it enters the eval. This approach is the synthetic rewrite option in `/claude-api build-eval`, offered alongside identifier-only storage and owner-anonymized samples for production data that cannot be kept as is.